**Showing and removing other participants' video in React**

To keep peers' video on screen up to date, the Zoom plugin's React example for the Zoom Video SDK (anthropics/knowledge-work-plugins) uses a function named `handleVideoChange`. When the payload's `action` equals `'Start'`, the function calls `stream.attachVideo(userId, VideoQuality.Video_360P)` and appends the result to the `videoContainerRef` element. Any other action leads to `stream.detachVideo(userId)`. The effect does nothing until both `client` and `stream` are set (`if (!client || !stream) return;`). It then subscribes the function, and unsubscribes it on cleanup, for the event `peer-video-state-change`.

```typescript
client.on('peer-video-state-change', handleVideoChange);

return () => {
  client.off('peer-video-state-change', handleVideoChange);
};
```